Lucía's travel assistant lost the response to a slow MCP tool call, and her only recourse so far has been to run the whole call again. SEP-1686 (Tasks), the Model Context Protocol proposal created 2025-10-20, offers deferred retrieval. When the call was wrapped in a task and that task has completed, the requestor sends `tasks/result` with the `taskId` in `params`. The proposal's example response holds a `content` array with one text item and `"isError": false`:

```json
{
  "jsonrpc": "2.0",
  "id": 4,
  "result": {
    "content": [
      {
        "type": "text",
        "text": "Current weather in New York:\nTemperature: 72°F\nConditions: Partly cloudy"
      }
    ],
    "isError": false,
    "_meta": {
      "modelcontextprotocol.io/related-task": {
        "taskId": "786512e2-9e0d-44bd-8f29-789f320fe840"
      }
    }
  }
}
```

Results remain available up to a server-defined duration after completion. Lucía should note that SEP-1686 is a historical record of the experimental `2025-11-25` feature.